`left_mouse_up`, an action of the browser toolset in the Claude beta Messages API, releases the left mouse button at a viewport coordinate, that is, a pixel position inside the browser viewport. Its input type is `BetaBrowserLeftMouseUpInput`. It is the counterpart of `left_mouse_down`, which presses and holds the button, and the two are paired to carry out a custom drag.